When a gateway wants a token and the Claude API wants a key, C# and Go clients on API version `2026-10-21` treat the token as their one credential and the key as an ordinary header named `X-Api-Key`. Have the gateway strip `Authorization` so that only the key reaches the API. For the header, the Anthropic Go SDK v2 uses an option passed next to `option.WithAuthToken`:

```go
option.WithHeader("X-Api-Key", apiKey)
```

The C# SDK v13 equivalent is to keep `AuthToken` set and add `X-Api-Key` to `ExtraHeaders`.